**`client.init()` in the web Zoom Video SDK**

`client.init()` initializes the client created by `ZoomVideo.createClient()` and takes three arguments: a language, a `dependentAssets` value and an options object. The Zoom plugin's Session Join Pattern passes `'en-US'`, `'Global'` and `{ patchJsMedia: true }`. Its comments list `'CDN'`, `'CN'` or a custom path as other values for `dependentAssets`, and show `webrtc: true` commented out with the note that it is enabled for HD video.

```javascript
const config = {
  language: 'en-US',
  dependentAssets: 'Global',  // or 'CDN', 'CN', or custom path
  options: {
    patchJsMedia: true,
    // webrtc: true,  // Enable for HD video
  }
};

await client.init(config.language, config.dependentAssets, config.options);
```